**Q: When I define a custom tool for Claude Managed Agents, where do I upload the code that implements it?**

You don't upload it. A custom tool's definition has three parts: a name, a description and an input schema. The handler code stays yours, and your own app answers the calls when the agent makes them.

That arrangement also tells you when a custom tool is the right choice: only when your own app must be the one responding. For other needs, Claude Managed Agents has better fits. Shell and file work is covered by the prebuilt `agent_toolset_20260401`, with tools such as `bash`, `read` and `edit`, and a third-party service such as GitHub, Linear or Slack is best connected through an MCP server.